An engineering director is puzzled. Her company finds security holes quickly, yet the security team still calls the business exposed. She asks where the risk is if the problems are already known.

Anthropic's May 21, 2026 article "How our partners are putting Opus to work for cybersecurity" locates it in the waiting period. It says much of vulnerability exposure lives in the gap between finding a vulnerability and fixing it, because four activities all take time: triage, prioritization, patch testing, and cross-team handoffs.

Her team can look at each of those four steps for delay. The article describes three partner offerings using Claude Opus that are aimed at closing the gap: Accenture's Cyber.AI, TrendAI Vision One, and Deloitte's Continuous Threat Exposure Management built on Deloitte Ascend.